A data engineer normally uses Claude Code with an API key. She launches the interactive walkthrough for running cloud sessions on her company's server, and although the session opens, its organization checks fail.

Her sign-in is the cause. The guided setup for a Claude Code self-hosted environment (public beta, Team and Enterprise plans) has to run on a machine that is signed in with `claude auth login`, using an account that holds an Owner role. With only an API key, or with a third-party model provider, the session starts but can't pass those checks.

If her account is an Owner, she signs in and reruns the setup:

```bash
claude auth login
claude self-hosted-runner setup
```

Without that role, an Owner can create the environment and hand her its secret for the manual steps.